The Kick plugin for Claude, listed in the Claude marketplace for the Kick accounting ledger, includes action tools whose names end in `_act`. Three of them begin with "transactions": `transactions_act`, `transactions_transfer_matches_act` and `transactions_document_links_act`. The listing also shows `categories_act`, `classes_act`, `counterparties_act` and `rules_act`, which have counterparts among the plugin's `_query` tools.